# Case Study: Finding the Report an Agent Said It Wrote

A developer asked a Claude Managed Agents session to review an auth module and save its findings under `/mnt/session/outputs/`. The agent finished its turn, and the developer, working only with cURL, needed the report on a laptop.

The download endpoint takes a file ID, and she had only the session ID. That is why retrieval starts with a listing. `GET https://api.anthropic.com/v1/files` accepts a `scope_id` query parameter, and passing a session ID there returns the files associated with that session:

```bash
curl "https://api.anthropic.com/v1/files?scope_id=$SESSION_ID" \
  -H "x-api-key: $ANTHROPIC_API_KEY" \
  -H "anthropic-version: 2026-10-21" \
  -H "anthropic-beta: managed-agents-2026-04-01"
```

She picked the report from the list, stored its ID in `FILE_ID`, and requested the contents:

```bash
curl "https://api.anthropic.com/v1/files/$FILE_ID/content" \
  -H "x-api-key: $ANTHROPIC_API_KEY" \
  -H "anthropic-version: 2026-10-21" \
  -o downloaded_file.txt
```

The `-o` flag saved the file as `downloaded_file.txt`. Had the agent written several outputs, she would have repeated the second command once for each file ID.

Comparing the two commands, she saw that the first had three headers and the second had two. The API key and `anthropic-version: 2026-10-21` appear on both, while the Managed Agents beta header, `anthropic-beta: managed-agents-2026-04-01`, appears only on the session-scoped listing. The third `/v1/files` call, the upload through `POST /v1/files`, follows the download in this respect: it sends the key and the version but no beta header.